Rafael is a solutions engineer preparing a demo for two customers, one on AWS and one on Google Cloud. He has the addresses and credentials sorted out and is staring at an empty `-d '{}'`, unsure what an agent run needs and whether each cloud wants a different payload.

One payload serves both demos. The curl examples for Create Session, the beta Claude Managed Agents endpoint POST `/v1/sessions`, use the same four fields on Claude Platform on AWS and on Google Cloud (Anthropic managed):

```json
{
  "agent": "agent_011CZkYpogX7uDKUyvBTophP",
  "environment_id": "env_011CZkZ9X2dpNyB7HsEFoRfW",
  "initial_events": [
    {
      "content": [{"text": "Where is my order #1234?", "type": "text"}],
      "type": "user.message"
    }
  ],
  "title": "Order #1234 inquiry"
}
```

`agent` given as an ID string pins the agent's latest version for the session. `environment_id` names the environment that defines the container configuration. `initial_events` holds the opening user message here, and `title` labels the session. Rafael substitutes his own IDs.